**Three permission scopes for Zoom whiteboards over MCP**

One write scope and two read scopes were advertised for Zoom whiteboard access over MCP, as recorded by the partner-built Zoom plugin for Claude in Anthropic's knowledge-work-plugins repository. The write scope is `whiteboard:write:whiteboard`, and the read scopes are `whiteboard:read:list_whiteboards` and `whiteboard:read:whiteboard`. A scope here is a named permission. The plugin's reference attributes all three to the protected-resource metadata of Zoom Whiteboard MCP.